**When a request depends on a missing or inactive user profile**

A Claude API request can depend on a user profile, the record of a platform's end customer, in two ways: by giving the profile's ID, or by naming a resource bound to the profile, an External Key for example. If the organization has no such profile, or the profile has stopped being active, the request fails with HTTP status 400. The error's details have the type `UserProfileNotFoundErrorDetails`, and its code is:

```
error_code: "user_profile_not_found"
```